People who wanted to use the Anthropic CLI (`ant`) with Microsoft Foundry got that support on 2026-11-04. On the same date, listing workspaces gained a filter by ID, named `ids`. Both features were delivered in a single release of the CLI, and its version number was 2.6.0.